Each month, Luis emails his accounting team when they near the budget that the firm's LLM gateway enforces. Most people read the email after they've been blocked, so he wants the warning inside Claude Desktop, in his own words.

The `banner` configuration key fits. Setting it shows a one-line notice across the top of the Claude Desktop window, which lets Luis warn people before they reach the spend limit.

His firm serves configuration per user from a bootstrap server, so the notice can differ from person to person. Each accountant's banner can carry that person's own figure, such as "You have used 82% of your monthly budget." To give people a clickable HTTPS link as well, for example to a page for budget requests, Luis sets `linkUrl` on the `banner`.